An admin who wants to follow learning progress in Claude Academy can see which courses each person enrolled in, the status of those courses, and when the person enrolled, finished, and earned a badge, alongside an email address or Claude account ID. This information comes from Claude Academy's organization reports and their CSV download. Neither one reveals the questions that users put to Claude.